To track which repository belongs to which agent session, a developer on a community-radio scheduling site was about to add a mapping table and maintain it by hand. All she needs is the identifier of the attached repository at the moment she changes its token.

Claude Managed Agents can report this on request. In the Anthropic Java SDK, under the beta namespace, `client.beta().sessions().resources().list(session.id())` returns the resources of a session, and the entries are found under `.data()`. Calling `.asGitHubRepository()` on an entry reads it as a GitHub repository, which makes its `.id()` available.

```java
var listed = client.beta().sessions().resources().list(session.id());
var repoResourceId = listed.data().get(0).asGitHubRepository().id();
```

This code takes the first entry of the list. The resulting `repoResourceId` is the value that `client.beta().sessions().resources().update(...)` expects as its first argument when the repository's authorization token is rotated.